### Every turn of my planner needs careful reasoning. Must I repeat the request each time?

*Users of my logistics assistant chain constraints together for the whole session. I've been appending a reminder to each message.*

Put it in the system prompt once. A line there steers adaptive thinking, the mode in which Claude determines whether to think and how much, on every turn of the conversation. This wording asks for more thinking:

```text
This task involves multistep reasoning. Think carefully before responding.
```

Check your effort level before relying on it. Effort is the main control on the Claude API, and prompt guidance is for when Claude still thinks too little or too much at the level that you chose.